**Inbound controls for cross-session messages**

Inbound controls are what a Claude Code session checks an incoming message against when another session sends it with the `SendMessage` tool. The check has three outcomes:

- **Delivered**: Claude Code passes the message to the receiving Claude.
- **Held**: Claude Code sets it aside and delivers it when you approve it, or when a later permission mode or settings change allows it.
- **Refused**: Claude Code drops it without delivering it.

Cross-session messaging requires Claude Code v2.1.224 or later on macOS and Linux, or v2.1.234 or later on native Windows.